A medical writer is preparing slides for a review meeting and hopes to reuse charts from a trial forecast. Past experience has left her wary of crowded plots with unlabeled axes. The Clinical Trial Forecast skill in the anthropics/life-sciences repository spells out what its charts should be in the simulation brief, the prompt given to the agent that builds the simulation. Figures are PNG files matching `figures/*.png`, and four rules apply to them. They are made with matplotlib. Each figure shows one idea. Axis labels carry units. Titles state the takeaway. She can check each image against those four points before placing it on a slide, starting with whether the title alone tells her audience what the chart shows.